**`status` and `rating` in security posture results**

Every control in the Claude Compliance API security posture response carries a `status` and a `rating`. The `status` states the reason for the control's result, and the `rating` is the result itself. Each status has exactly one rating, drawn from `passed`, `failed`, `not_attested` and `descriptive`. For example, `exceeds_baseline` is rated `passed` and `review` is rated `failed`. More values can be added. Code that meets an unknown `status` should count the control by its `rating`, and it should read an unknown `rating` as not Passed.